A cell atlas curator wants existing cell type annotations carried over to unannotated cells, but many of the assigned names look wrong.

For poor label transfer with scANVI, the scvi-tools model that uses cell type labels, the troubleshooting guide in Anthropic's Bio-Research plugin (anthropics/knowledge-work-plugins) gives three steps. Check how the labels in `cell_type` are distributed. Relabel low-confidence cells, those with `prediction_score` below 0.5, as "Unknown". Then train the underlying scVI model longer before building scANVI on it: up to 300 epochs for scVI, followed by up to 100 epochs for scANVI.

```python
print(adata.obs['cell_type'].value_counts())

adata.obs.loc[adata.obs['prediction_score'] < 0.5, 'cell_type'] = 'Unknown'

scvi_model.train(max_epochs=300)
scanvi_model = scvi.model.SCANVI.from_scvi_model(scvi_model, labels_key="cell_type")
scanvi_model.train(max_epochs=100)
```